To show each school who had signed in to Claude, a developer for a network of language schools planned a nightly job that would look up every teacher's school and redistribute the central records by hand.

For these events the job is unnecessary. The Activity Feed of the Claude Platform Compliance API records sign-ins and sign-outs once for the parent organization and copies them to the member's linked organizations. Four types are in this group: `sso_login_succeeded`, `magic_link_login_succeeded`, `social_login_succeeded`, and `user_logged_out`. Each school reads its copies with a key restricted to that one organization.

Copying is limited to three groups of activity types: sign-ins and sign-outs, failed sign-ins, and security setting changes. No other type is copied. The feed also does not backfill, so activities from before December 2026 have no copies.